"Who patches what?" asks the operations lead at a regional weather-data service. Her team is about to move its forecast-report agent's tool execution onto its own servers, and she wants a two-column checklist before signing off.

Self-hosted sandboxes for Claude Managed Agents (beta, header `managed-agents-2026-04-01`) split security duties between the two parties. Anthropic's column is the same in every environment and covers the parts that Anthropic runs: the integrity of sessions and the work queue, multitenant isolation, and agent-context minimization.

Her team's column is longer. It includes the quality and hardening of the sandbox image, outbound network rules, storage and rotation of the environment service key, handling of per-session secrets, separation of untrusted workloads, the permissions that tools run with, retention of logs and session content, and the local working copies of memory stores under `/mnt/memory/`.